`ArchiveAgent`, mapped to `POST /v1/agents/{id}/archive`, lets a principal archive an agent on Claude Platform on AWS. Agents support archiving only, and no IAM action for a hard delete exists. It is one of three actions that write under `/v1/agents`; the other two are `CreateAgent` (`POST /v1/agents`) and `UpdateAgent` (`POST /v1/agents/{id}`). A policy blocks every agent write only when all three are denied.